**Q: I've been handed a Zoom SDK upgrade and have never done one. How should I prepare before I change any dependencies?**

The SDK Upgrade Guide in the partner-built Zoom plugin, from Anthropic's knowledge-work-plugins repository, lists four preparation steps for the Zoom Meeting SDK and Video SDK:

1. Read the changelog for the version you are targeting.
2. Note the breaking changes and deprecations.
3. Test in a development environment.
4. Plan the migration for any deprecated APIs.

For the first step, the official Zoom changelog is at https://developers.zoom.us/changelog/. As an example of what the fourth step covers, the guide says that `ZoomMtg.init()` is replaced by `client.init()` in Web SDK 3.x.